**Separating input, cache and output tokens in the Enterprise usage report**

Input processed without the cache, input read from the cache, input used for cache creation and generated output are counted separately in each row of the Claude API's legacy Claude Enterprise token usage report. The matching fields are `uncached_input_tokens`, `cache_read_input_tokens`, the `cache_creation` object and `output_tokens`. API request volume sits beside them in `requests`, which can be null and which counts execution spans for code-execution events. These rows fill the `results` array of `GET /v1/organizations/analytics/usage_report` (scope `read:analytics`). For new integrations, the recommended endpoint is `GET /v1/organizations/analytics/usage`.